**Compile waits that keep coming back**

A wait meant to be paid once can turn into a recurring one. Consider a form-filling service on the Claude API that derives its response schema from whichever fields each form contains. Every unfamiliar schema has to compile, and even a familiar one stays in the compiled cache only for a while after it was last used. The service avoids the repeated delay by settling on stable schemas and a stable tool set, which is the recommended practice for structured outputs.